**Does risk detection replace my other controls?**

*We're hardening a self-hosted Claude Managed Agents server. If Claude reviews sessions for us, is it one or the other with vaults and network limits?*

They can all be used together, and each does a different job. Risk detection has Claude review sessions and tell you when an agent did something risky. The other controls work like this:

- **Permission policies** decide each tool call before it runs.
- **Credential vaults** keep credentials out of the agent's prompt and out of its sandbox.
- **The egress gateway** restricts which hosts sandboxes can reach.

Those three limit what an agent can do or access, while risk detection examines the transcript of what the agent actually did.